# Design note: context management for a long research agent

**Problem.** The agent runs on the Claude API and writes research reports, a job that can take hundreds of tool calls. Every call and every result is added to the conversation, and the conversation must fit in Claude's context window. The design needs a way to shorten the conversation during the task.

**Decision.** Use server-side compaction, which is in beta and is enabled by the header `compact-2026-09-04`. Claude writes a summary of the conversation, and that summary stands in for the older messages. It is far shorter than what it replaces, so the agent can keep going. The feature fits long-running agent tasks like this one, where tool traffic makes the conversation grow steadily.

**Size tracking.** After each response, the agent reads the `usage` field and sums `input_tokens` and `output_tokens`. The following request consists of the last request plus Claude's reply, which makes that sum a rough forecast of its size. The agent asks for a summary when the sum passes a chosen limit set well below the context window.

**Handling files.** The summary is plain text, so images and documents from the replaced messages are not carried forward. The agent therefore keeps its own copies of the files it sends, such as a PDF of survey results. When a step after compaction requires Claude to look at one of them, for instance to read a chart, the agent attaches the file to that request again.